**Reconciling a dashboard with the Security posture page**

If an internal dashboard built on the Claude Compliance API labels a control differently from Claude's Security posture page, two documented mismatches are worth checking first. The page may say Passed for an automatic control whose check fails but which has a Completed attestation in effect, while the API returns `failed`. Or the page may say Descriptive for a manual control that nobody can attest to, while the API rates it `not_attested`; that control's `status` is `attestation_not_enabled`.